After a season of rehearsal setups, a systems administrator at a congress venue finds the ADITUS Evo platform cluttered with trial events, placeholder exhibitors and unused badge designs. Clearing them one at a time would be slow, so she looks for a way to remove many together.

Six bulk-delete tools appear in the Claude marketplace listing for ADITUS Evo, the MCP connector that links AI assistants with the platform:

```
delete_events_bulk
delete_exhibitors_bulk
delete_articles_bulk
delete_article_groups_bulk
delete_selections_bulk
delete_ticket_badge_layouts_bulk
```

The `_bulk` ending separates them from the connector's single-record tools, which end in `_by_id`. Her trial events correspond to `delete_events_bulk`, her placeholder exhibitors to `delete_exhibitors_bulk`, and the badge designs to `delete_ticket_badge_layouts_bulk`. The remaining three cover articles, article groups and selections.